**Reading one argument at a time in a Claude Code custom command**

A custom command in Claude Code sometimes needs a single argument picked out by its index. The way to write that changed on January 23, 2026, with version 2.1.19. An index that used to follow a dot, as in `$ARGUMENTS.0`, moved into square brackets, giving `$ARGUMENTS[0]`. For a shorter way to reach individual arguments, the same version introduced numbered shorthand such as `$0` and `$1`.